**The token already in the pod is the wrong one**

A podcast transcription tool on EKS found a token file at `AWS_WEB_IDENTITY_TOKEN_FILE` and sent it to the Claude API's token exchange. The exchange fails.

That file comes from IAM roles for service accounts (IRSA). Its audience is `sts.amazonaws.com`, and it's meant for AWS API calls. A Workload Identity Federation rule for EKS matches the audience `https://api.anthropic.com`, and an `aud` claim that differs from the rule is the most frequent EKS-side reason for a failed exchange.

The fix is a second, dedicated token in the Pod spec:

```yaml
volumes:
  - name: anthropic-token
    projected:
      sources:
        - serviceAccountToken:
            audience: https://api.anthropic.com
            expirationSeconds: 600
            path: token
```

The developer mounts the volume at `/var/run/secrets/anthropic.com`, sets `ANTHROPIC_IDENTITY_TOKEN_FILE` to `/var/run/secrets/anthropic.com/token`, and stops sending the IRSA token to Anthropic.